**My hook never sees `idle_prompt`**

*I registered a `Notification` hook in the Claude Agent SDK so I'd hear about `idle_prompt` events. Nothing ever arrives. Did I misconfigure it?*

Even a correctly registered hook won't receive that type. Claude Code emits `idle_prompt`, along with types such as `auth_success` and `elicitation_dialog`, from interactive UI, and SDK sessions don't run that UI. None of them triggers a `Notification` hook in a Claude Agent SDK session, in Python or in TypeScript.

The types that do run the hook there are `elicitation_complete`, `elicitation_response`, `plugin_notification` and `permission_prompt`. The last one fires after a permission request has waited about six seconds on your `canUseTool` callback, and it requires TypeScript Agent SDK v0.3.233 or later, or Python Agent SDK v0.2.139 or later.